A contractor is writing an integration for a hotel group that uses Claude in Slack. The group is on Claude Enterprise and has given him a key, but he still needs to know where to send requests and what must accompany them.

He is working with the Claude Tag API, which reads and changes Claude Tag settings on Slack channels and workspaces. Two identifiers matter. The endpoints are under this path:

```
/v1/organizations/claude_tag/
```

They are used with this header:

```
experimental-claude-tag-2026-10-21
```

The endpoints are in beta for Claude Enterprise. The date inside the header, 2026-10-21, differs from the date of Anthropic's announcement, October 23, 2026, so he should copy the header exactly as written. His key should be an Admin API key carrying the `read:claude_tag` or `write:claude_tag` scope.